A Claude Enterprise parent organization centralizes identity across all of its linked organizations. It carries no workloads, and it does not appear anywhere in Claude Console. For that reason the parent is not listed when someone creates an Admin API key there, and its absence is expected. Claude Console only ever shows the Claude Console organizations linked beneath the parent.